**Do I really need a test suite for my prompts, or can I just eyeball a few responses?**

I tweak my Claude prompt, read three or four answers, and decide whether it got better. Is anything more formal worth the effort?

Yes. The Claude Cookbook recipe "Building evals", published March 3, 2024, treats getting the highest accuracy from Claude on a task as an empirical science and a process of continuous improvement. It calls a good system for offline evaluation critical to success, and it gives two situations where that system matters. One is finding out whether a prompt change made the model perform better on a key metric. The other is gauging whether the model is good enough to launch into production. An evaluation (an "eval") gives you a score for both questions.